Suspect parts that have left the plant usually need immediate action. Shipments not yet delivered, found in ERP shipment records, are typically intercepted at the carrier while the plant can still stop them. For delivered shipments, also found in the ERP and not on the `inventory` tab, the customer is notified and asked to quarantine the receipt. Parts already installed or shipped on do not show in plant records at all, so the customer has to be asked. The `ncr-writeup` skill in Anthropic's Claude for Manufacturing plugin names these locations `in_transit`, `at_customer` and `installed_at_customer`.